`additionalProperties` has one permitted value on object schemas in Claude structured outputs, which covers both JSON outputs and strict tool use: `false`. Any other setting returns a 400 error. The result is that an object is closed, and Claude can return only the keys the developer has listed. Keys are listed in one of two places: under `properties` in the JSON Schema, or as fields of the class or schema handed to the SDK. The object below can come back with `city` and `country` and nothing else.

```json
{
  "type": "object",
  "properties": {
    "city": { "type": "string" },
    "country": { "type": "string" }
  },
  "required": ["city", "country"],
  "additionalProperties": false
}
```